Rafael wrote a nightly script that treats his plugin's test results as complete unless they are flagged as cut short. One morning the results carry no such flag, yet the later cases are full of zeros.

His account reached a limit partway through the suite. Claude Code's `claude plugin eval` makes real model calls for every run, counted against the plan's usage or the API bill. In v2.1.299 and later, runs that end with a usage-limit or rate-limit error score 0 without grading. The suite still finishes and isn't marked `partial`, so a script that looks only for that marker misses the problem.

The command does exit non-zero in this situation, so Rafael can check the exit code. Under `--json`, he can also read each run's error at `cases[].arms.with[].error` or `cases[].arms.without[].error`. He re-runs the suite after the limit resets.